Because .docx and .pdf files are materially slower to produce than markdown, an advisor's estate brief arrives first as a markdown file. Conversion is then raised as a question in the closing chat message, and a heavier version is generated only if the advisor requests one. This ordering, with markdown by default and the other two formats on request, is the instruction given to Claude by the estate-and-tax-brief skill in Anthropic's Claude for Financial Advisors plugin.